The sandbox path delivered with each skill keeps same-named skills distinct in Claude Managed Agents (beta). Skills discovered in a mounted GitHub repository work together with skills attached through the agent's `skills` array (`Skills` in C# and Go). If a repository skill has the same name as an attached one, or as a skill from a second mounted repository, neither is dropped, and the agent receives each under its own path.